**Q: Agent, environment, session, events: what's the difference in Claude managed agents? I assumed "agent" and "session" meant the same thing.**

They are separate. Managed agents on Claude Platform, where Anthropic runs the agent loop for you, have four primitives that come in this order:

1. **Agent**: the persona, made up of the model, system prompt and toolset. It is reusable across many runs.
2. **Environment**: where the agent runs, covering cloud or self-hosted, networking config and so on.
3. **Session**: a single run of an agent inside a certain environment. This is the unit of work.
4. **Events**: the messages flowing in and out, including the agent's actions, tool calls, results and replies.

One agent can therefore back many sessions, while each session represents just one run.